Mei tries to link her work email to her personal Claude account and gets this message: "This corporate identity belongs to an Enterprise that manages access through their own Claude account."

It appears when connecting a service through a Claude connector. The service account she's connecting uses an email address on a domain that an Enterprise organization has verified, and that organization restricts connections to its own Claude accounts only. Her personal Claude account is outside the organization, so the connection is refused.

To use it, Mei signs in to her organization's Claude account and connects the service there. If she doesn't have a Claude account in that organization, she contacts her admin for access.